**Teams plan or Console for Claude Code?**

*We're a small engineering org with nobody spare to run infrastructure. My cofounder says Console, I say a Teams plan. Who's right?*

For your situation, Claude for Teams / Enterprise fits, and it is the default recommendation for organizations deploying Claude Code. One subscription covers both Claude Code and claude.ai, and there is no infrastructure for you to operate. Your cofounder's option, Claude Console, is the API provider to choose when an organization is API-first or prefers pay-as-you-go billing. If neither of those describes you, start with Claude for Teams or Enterprise.